**Who changed a plugin versus who uses it: same place?**

*My manager asked two things: when the served version of a plugin last changed, and how often people use its skills. I assumed the Plugins API had a stats or history endpoint for both. We're on Claude Enterprise.*

Each question goes to a different API. The events that the Plugins API emits are queried on the Compliance API Activity Feed. For the first question, look for `claude_plugin_served_version_updated`, which is emitted when the served version changes. Writes through the Plugins API are attributed to the API key as an `api_actor` carrying its `apikey_` ID, and a write that changes no field or setting records nothing.

Usage reporting comes from the Analytics APIs, which report which plugins and skills members use, and how often.